The pane that opens when you run `/diff` in an interactive Claude Code terminal session is drawn by a mod, a plugin that ships with Claude Code and takes over the command. The command itself doesn't depend on that mod, because Claude Code has a built-in version of `/diff` that responds once the mod is disabled. To make that switch, run `/plugin` and disable `cc-plugin-diff`.